**Export a key or log in through the browser? I can't tell which one `ant` expects on my laptop.**

Either works. The `ant` CLI, Anthropic's command-line tool for the Claude API, offers two ways to authenticate on a developer's own machine. One is a static API key that you export as `ANTHROPIC_API_KEY`. The other is an OAuth profile: `ant auth login` opens a browser, exchanges your sign-in for a short-lived token and stores it as a profile, which leaves you no static key to manage.

```sh
# Option 1: static key
export ANTHROPIC_API_KEY=...

# Option 2: OAuth profile
ant auth login
```

The browser login is meant for development on your own machine. CI jobs, servers and containers should use Workload Identity Federation.